**Passing a schema only when an agent's config defines one**

Some agents in Anthropic's agent-sdk-workshop, which uses the Python Claude Agent SDK, may need validated JSON while others keep returning prose. The workshop's conceptual wiring has `_build_options()` in `agent_base.py` look for a schema with a default of `None` and add it to the options only if one exists:

```python
output_schema = getattr(config, "OUTPUT_SCHEMA", None)
if output_schema:
    options_kwargs["output_schema"] = output_schema
```

Check current docs for the real parameter name, since it may differ by SDK version. A breakout agent opts in through its `config.py`, pointing `OUTPUT_SCHEMA` at a schema class such as the `AccountBriefing` dataclass:

```python
OUTPUT_SCHEMA = AccountBriefing
```